# Change request template: removing a Slack channel from Claude Tag

Fill in this template before using Anthropic's Terraform provider to remove a Slack channel from Claude Tag, where Claude's settings for the channel are stored. The provider calls the Claude Tag API, a beta limited to Claude Enterprise organizations.

**Field 1: Is removal the goal?** Removal needs two runs of `terraform apply`, since the channel resource carries deletion protection. If you only want Terraform to stop managing the channel, a single apply with `removed` blocks does that, and this form is the wrong one.

**Field 2: Does a restricted compliance configuration apply?** The Claude Tag API usually rejects a removal while Claude is on, and an inherited on state is treated like one set on the channel itself. Under a restricted compliance configuration, removal goes through with Claude on, so `enabled` must stay unchanged.

**Field 3: Paste the first change.** Without that configuration, it follows this shape, with `deletion_protection` beside `settings` rather than inside it:

```hcl
resource "anthropic_beta_claude_tag_slack_channel" "incidents" {
  slack = {
    workspace_id = "T01ABCD2EFG"
    channel_id   = "C0123456789"
  }

  deletion_protection = false

  settings = {
    enabled = false
    # keep the channel's other settings here
  }
}
```

Record when this first apply ran.

**Field 4: Sign off on the second stage, in this sequence.**

1. The channel has been checked in claude.ai.
2. Transcripts that must be kept have been exported.
3. The `anthropic_beta_claude_tag_slack_channel` resource block has been deleted.
4. `terraform apply` has been run again.

**Field 5: Rollback plan.** Write "none" for the second apply. The removal is permanent and deletes the channel's settings, sessions, memory, and other Claude Tag data.